Default Workspace access on Claude Platform is broad. All service accounts can use it, as can all users whose organization role allows API access, and this comes on top of any workspace they have been added to. Since Files API uploads are accessible across their workspace, files that must stay separate should be kept in their own workspace and accessed only with keys scoped to that workspace.